**Q: We're starting from Claude Code's HIPAA example settings and will probably approve a few more hosts and plugins over time. What should we keep in mind when we do?**

The HIPAA settings example README in the anthropics/claude-code repository warns that its files don't cover anything an organization later allows. For hosts, a sandboxed command can send data to any allowlisted host, meaning any host in `sandbox.network.allowedDomains`. That includes other repositories on the same Git host, not only the one a developer is working in. For extensions, an approved plugin, MCP server, or hook runs outside the sandbox, so the sandbox's limits don't apply to it.